**Two actions that delete a workspace's Claude Tag data**

A Slack workspace's Claude data, such as sessions, transcripts, memory, channel routines and account links, can be deleted from either side. One route is **Disconnect** in Claude Tag admin settings. The other happens in Slack, needs no prior disconnect, and removes the same data, apart from an exception on Slack Enterprise Grid: uninstalling the Claude app from the workspace.